**Specification Enhancement Proposals in the Model Context Protocol**

Major changes to the Model Context Protocol (MCP) are proposed primarily through Specification Enhancement Proposals, abbreviated SEPs. A SEP has two parts: a concise technical specification of the proposed feature and a rationale that explains why it is proposed.

Every SEP carries a number, and the number is its address. On the Model Context Protocol docs site, the path `/seps/<number>` leads to the proposal, so `/seps/1850` opens SEP-1850.

The MCP index of SEPs lists 46 proposals and gives each one a status, a type and a creation date. Of the 46, 45 have the status Final, which means that the SEP is finalized with its reference implementation complete. One has the status Accepted, which means that it was accepted and is awaiting a reference implementation. That proposal is SEP-3398, "Release Cycle Updates", created 2026-09-17.

The type is one of three values: Standards Track, Extensions Track or Process. SEP-3398 is a Process proposal.

A title alone does not settle the type. Two Final proposals deal with the MCP extension mechanism itself, and neither is typed Extensions Track. SEP-2133, "Extensions", created 2025-01-21, is Standards Track. SEP-3392, "Extension Lifecycle", created 2026-09-25, is Process. They are found at `/seps/2133` and `/seps/3392`.